`system_changed`, like the other `*_changed` types (`model_changed`, `tools_changed`, `messages_changed`) that cache diagnostics places in `cache_miss_reason`, means the Claude Messages API request differed from the previous one. How much it matters depends on `usage.cache_read_input_tokens`. With low or zero reads, as below, fix the cause that `type` names. With high reads, which is rare, the change came late in the prompt and an earlier `cache_control` breakpoint still hit, making the fix worthwhile but low impact.

```json
{
  "usage": { "cache_read_input_tokens": 0 },
  "diagnostics": {
    "cache_miss_reason": {
      "type": "system_changed",
      "cache_missed_input_tokens": 41850
    }
  }
}
```